**Code Review: where reviews run**

Code Review, the Claude Code feature that reviews GitHub pull requests, runs its reviews on Anthropic infrastructure. As a result, a team doesn't add workflow files to the repositories being reviewed. An Owner or Claude Ship admin of the Claude organization turns the feature on in Organization settings > Claude Ship on claude.ai and adds repositories from there.